**Retrieving company, pipeline and position data from Breezy Hire**

For Breezy Hire data other than candidate records, Claude has six retrieval tools to work with. Three concern the company: `get_company`, `get_company_questionnaire` and `get_company_template`. One, `get_pipeline`, concerns the pipeline. The last two, `get_position` and `get_position_custom_attributes`, concern positions. The plugin that provides these six tools is Breezy HR MCP, listed on the Claude marketplace.